A new law clinic student needs to know where to send a walk-in with an out-of-scope issue, which languages clients speak, which courts and judges and local quirks apply, where case files live, and what review takes place before anything reaches a client or court. Anthropic's legal-clinic plugin groups such questions under five headings: practice areas, clients, jurisdiction, case management and supervision. Together they form Part 1 of the walkthrough in the plugin's ramp skill, published in the anthropics/claude-for-legal repository.